**We budget engineering time by the year. What's the earliest we could be forced to move off Claude Haiku 5.5?**

Not before October 7, 2027. Anthropic released Claude Haiku 5.5 (`claude-haiku-5-5`) on October 7, 2026, and its retirement is listed as "Not sooner than October 7, 2027", exactly one year after the release.

Read that date as a lower bound. It tells you the model won't be retired earlier, and it doesn't say that retirement happens on that day. For your yearly planning, treat October 7, 2027 as the earliest possible cutoff, and check the model deprecations page, which tracks lifecycle status and retirement commitments for every Claude model: https://platform.claude.com/docs/en/about-claude/model-deprecations